**I've got an Anthropic API key and the ID of a Managed Agents deployment run. Could someone just give me a curl command I can paste to see it?**

Set `ANTHROPIC_API_KEY` and `DEPLOYMENT_RUN_ID` in your shell, then call the beta Get Deployment Run endpoint on the Claude API:

```bash
curl https://api.anthropic.com/v1/deployment_runs/$DEPLOYMENT_RUN_ID \
    -H 'anthropic-version: 2026-10-21' \
    -H 'anthropic-beta: managed-agents-2026-04-01' \
    -H "Authorization: Bearer $ANTHROPIC_API_KEY"
```

The key is passed as a bearer token in the `Authorization` header, and the run's unique identifier is the final part of the URL. What comes back is a `BetaManagedAgentsDeploymentRun`, the record of that one deployment execution. This command is for `api.anthropic.com`; Claude Platform on AWS and Google Cloud (Anthropic managed) use different URLs and credentials.